**I switched to `auto` and named the tool in my message, but Claude Sonnet 5.6 stops before calling it. What am I missing in Python?**

Check effort and `max_tokens`. Thinking counts toward `max_tokens`, and unless you set an effort level and leave room for thinking, a Claude Sonnet 5.6 response can end before the tool call:

```python
client.messages.create(
    model="claude-sonnet-5-6",
    max_tokens=16000,
    output_config={"effort": "medium"},
    tools=[{**tool, "strict": True} for tool in tools],
    tool_choice={"type": "auto"},
    messages=[
        {
            "role": "user",
            "content": "What's the weather in Paris? Use the get_weather tool.",
        }
    ],
)
```

Here `tools` is your list of tool definitions, and the comprehension turns on strict tool use for each one; keep it to tools that need it. Naming `get_weather` steers the model without forcing it, so also handle an answer with no call.